**Pre-migration review: what should I audit before pointing our app at a self-hosted Claude Managed Agents server?** *My lead wants a checklist, and I expect the API surface to be the biggest item.*

The API surface is the part that carries over. Routes, the event stream, and the error format are the same as on the hosted service, so your current SDK talks to either one. Spend the review on three lists:

1. Hosted features that your server lacks, such as cloud environments, webhook notifications, and Dreams.
2. Features that stay off until a server setting enables them, such as MCP servers and the Files API.
3. Features that behave differently, such as retries, which leave a session `running` and never show `rescheduling`.

Check your application against each list before moving it.